**When the `system` value is locked but more guidance is needed**

An operator may find, twenty turns into a session, that the agent should follow an extra rule, such as a preferred report format. Editing `system` through a session update is not possible in Claude Managed Agents (beta), since that field is fixed for as long as the session lives. Appending is still an option if the session's model supports it. The operator sends a `system.message` event, which adds system-level guidance mid-session and leaves the configured field untouched.